**One config change for both old Haiku models?**

*Hey folks, our support bot uses Haiku 3 for routing and Haiku 3.5 for drafting replies, both on the Claude API. Both calls are failing now. Can I set them to the same thing, or does each have its own successor?*

Set both to `claude-haiku-4-5-20251001`, which Anthropic recommends in place of either model. The calls fail because the models are retired, meaning no longer available: Claude Haiku 3.5 since February 19, 2026, and Claude Haiku 3 since April 20, 2026.

```text
claude-3-haiku-20240307    ->  claude-haiku-4-5-20251001
claude-3-5-haiku-20241022  ->  claude-haiku-4-5-20251001
```

On the Claude API, the Messages API answers a request for a retired model with a 404 `not_found_error`. Test the routing and drafting tasks on the replacement to measure how it performs on each.